**Q: Our owner added our Workato workspace URL as a custom connector in Claude, but it shows Workato's name and branding with no "Custom" label. Did it get swapped for a different connector? Should we redo it?**

Nothing was swapped, and you don't need to remove it or add it again. When a custom connector's URL is on a domain that matches a listing in the Connectors Directory, as a Workato workspace URL does, Claude displays it with that service's name and branding instead of the "Custom" label. Only the appearance differs. It's still your own connector: it connects to the exact URL your owner entered and uses the tools of your remote MCP server. Team and Enterprise members can click "Connect" on it as usual.